**No default propagator when OpenTelemetry for Java is built in code**

An OpenTelemetry for Java instance that you assemble in code starts without any propagator, which is the part that writes trace context into request headers. Setting a tracer provider does not supply one. For that reason, code that prepares tracing for Claude API calls through the Anthropic Java SDK adds one more line to the `OpenTelemetrySdk.builder()` chain, ahead of `buildAndRegisterGlobal()`. That line installs the W3C trace context propagator through `setPropagators`:

```java
.setPropagators(ContextPropagators.create(W3CTraceContextPropagator.getInstance()))
```